The build-connector skill's Zapier reference in Anthropic's Small Business plugin covers the case where volume makes Zapier's per-task billing absurd, giving a nightly pull of two thousand records as its example. It tells Claude to stop and say so plainly rather than present a bad Zapier bill as the only option. It adds that high volume is still not a reason to hand-build against the app's raw API, and that a scheduled export is usually the right answer at that scale.